Suppose a Claude-powered app already scores well on its eval but costs too much or responds too slowly. Cutting cost or latency while quality holds is a goal that fits the same run, read, change and re-run loop used to raise a quality score. Both kinds of goal belong to hill-climbing on an eval, the workflow started by `/claude-api hillclimb`.